**Standard artifacts in Claude Cowork**

Claude Cowork now makes standard artifacts, according to an entry in Anthropic's claude.com changelog filed under the product Claude and the feature Artifacts. "Standard" here means that an artifact made in Cowork works like any other artifact in Claude. The entry, titled "Claude Cowork now makes standard artifacts," also states that these artifacts are generally available.